**Pushes in Claude Code auto mode**

Auto mode, the Claude Code permission mode in which a classifier model reviews actions, allows pushes to any branch of the repository you're working in by default, the default branch included. The allowance does not extend to a non-default branch whose name marks it as a deploy or publication target, such as `production` or `gh-pages`; the classifier judges those pushes on their own terms. Three other checks remain in effect: the classifier tests the pushed content against its other rules, `permissions.deny` rules can block push commands as written in every mode, and the remote's branch protection still applies.